A bakery's label printer takes a short product blurb from Claude Fable 5.2 (`claude-fable-5-2`). The Python script grabs whatever sits at position zero of the response's `content` array and expects the blurb to be there.

Position is the wrong thing to rely on. A Messages API response holds `content` as an array of typed blocks, and the `text` block can follow a `thinking` block. Claude Fable 5.2 always uses adaptive thinking, where Claude determines when and how much to think, and it can't be turned off. Selecting by type finds the blurb wherever it falls:

```python
import anthropic

message = anthropic.Anthropic().messages.create(
    model="claude-fable-5-2",
    max_tokens=1024,
    messages=[{"role": "user", "content": "Write a label blurb for rye sourdough."}],
)
blurb = next(block.text for block in message.content if block.type == "text")
```

The expression walks the blocks in order and returns the text of the first one whose `type` is `text`.